HubSpot's `scheduledAt` value sets when a staged post is scheduled, and according to the social-content-engine skill in Anthropic's small-business plugin, HubSpot rejects a post with a validation error if that value is in the past. The skill points out how this arises: a content calendar is built on an earlier date, and by the time the owner stages it, some dates may have passed. In the skill's example the rejected post returns a 400.